The HIPAA configuration is an organization setting in Claude Enterprise. It brings Claude Code (local mode) and Cowork (local mode) under the organization's Business Associate Agreement (BAA) with Anthropic. Local mode refers to sessions that run on a member's own computer, in the terminal, in the Code tab of Claude Desktop, or in Cowork in Claude Desktop. The organization's Primary Owner applies the configuration to both products.